**`defaultHeaders` on a TypeScript client that holds no credential**

`defaultHeaders` is where an Anthropic TypeScript client states that it has no credential because a proxy adds one on the way to the Claude API. SDK v0 allowed two spellings, `"X-Api-Key": null` and `Authorization: null`. SDK v1, the release for API version `2026-10-21`, accepts only the second:

```typescript
const client = new Anthropic({
  defaultHeaders: { Authorization: null }
});
```